An author developing a Claude Code plugin may want to try out the copy sitting on their disk without installing it. Claude Code supports this by loading the plugin for just one session, in place of an install. To do it, launch Claude Code from the shell and include the `--plugin-dir` flag.